A Claude Code deep link is a `claude-cli://` URL that opens Claude Code in a new terminal window, optionally with a working directory and a pre-filled prompt. It is commonly used in two forms. The first is a Markdown link inside a document such as an incident runbook, which a reader clicks. The second is a command inside a shell script, alias or automation, where the operating system's URL-opening command receives the link as its argument. Both forms need the `claude-cli://` handler to be registered on the machine.